A prefix-matching channel in Claude Tag on-call (Team and Enterprise plans) is a Slack channel whose name fits the on-call's channel-name prefix, such as `incident-`. By default, once Claude is in such a channel, the channel gets the on-call's connections, repositories, and skills. That holds as long as the channel has no guests and isn't shared with another workspace or organization. Separately, Claude doesn't work in channels that the organization has turned off or blocked by name.